**Months ago I added "stop and review at the first error" as a safety check. Harmless to leave in for Claude Fable 5.2?**

It isn't harmless. A validation condition like that can block autonomous work, so remove the stopping conditions you don't need, or narrow them. Look through the agent's memory as well. An old note such as "never retry" stays in force for Claude Fable 5.2, which keeps following it until you delete it, so clear such notes once they stop being relevant. Apply these removals in new conversations, because a stored conversation resumed after `system` or an earlier message changed can fail with a 400 error. After loosening the rules, continue to route risky or irreversible actions through a confirmation step of your own.